**I figured a "Deprecated" Claude Desktop key keeps working until it's finally removed, so we left a few in our config. Is that right? And is "Beta" similar?**

That assumption is wrong for third-party (3P) deployments. Once a Claude Desktop configuration key is labeled "Deprecated", the app on those deployments no longer reads it and ignores any value you set. The keys you left in place have no effect, and you should remove them from your configuration.

"Beta" is a different kind of label. It tells you that the feature the key configures is in beta, and it does not mean the key has been retired.